Anthropic's data team describes a tension in designing analytics agents in its June 2026 article on self-service analytics with Claude. Agents are often significantly more performant the more context they have, the team says, yet broad data access cuts against most companies' governance posture. According to the team, a company's comfort around access controls and internal data privacy determines whether it builds one agent or many scoped ones.